The ZDR eligibility list CSV, which Anthropic publishes so that companies on Claude Platform can check their customers ("end customers") for zero data retention (ZDR), has a header row and two columns: `legal_name` and `domains`. Several domains for one company are separated by semicolons, and some companies have no domain listed. You compare each end customer's domain and legal name with the file on your own systems, using your own tools or the matching script from your Anthropic account team. This check doesn't involve sending end-customer names to Anthropic.